Zero Data Retention (ZDR) is available on request for Claude Platform on AWS. An organization gets it enabled by contacting its Anthropic account representative. As for data retention in general, Claude Platform on AWS follows the same policy as the first-party Claude API, which is the API that Anthropic offers and bills directly.